**Q: Two POST endpoints for memories. Which one when?**

It depends on whether the memory exists yet. In a Claude Managed Agents memory store (beta), which is storage that carries information across agent sessions, the two calls have separate jobs:

- `POST /v1/memory_stores/{memory_store_id}/memories` is create. It puts a new memory at the `path` you give, and it does not overwrite.
- `POST /v1/memory_stores/{memory_store_id}/memories/{memory_id}` is update. It modifies a memory that is already there, and you identify that memory by its ID in the URL.

So create can't serve as a way to replace existing text. To change `/preferences/formatting.md` after it has been written, take that memory's ID and call update.